Before an application can give Claude more thinking on difficult turns and less on easy ones, something must label the turns. An application that knows the task type can route on that. Otherwise a classifier can make the call, but running it costs money and its errors affect results, so both enter the accounting. Since capability is being exchanged for lower spend, check the outcome against the project's eval. These requirements come with varying effort between user turns on the Claude API, done through the per-message form of effort where accepted.